The database of a legal-drafting app has a single column called "Claude ID" for each law firm, and the developer can't remember which of two stored values belongs in it.

The two values name different records in linked billing, a part of the Claude Platform OAuth beta. The first is the user profile ID, which begins with `uprof_`. The app's owner creates that user profile in its own organization in order to link the firm. The second is the `connection_id`, which begins with `ocon_`. Linking creates this connection, and it is the record that ties the firm's Claude organization to the profile.

The developer should use two columns and store both IDs at link time. Managing the customer later, such as checking status or unlinking, starts from these stored IDs.